# Troubleshooting a memory tool implementation

Claude's memory tool stores files under `/memories`, and your application's handler carries out each operation that Claude requests. These entries cover problems in that handler.

**A file operation failed, and the handler has no way to tell Claude.**
Send the failure back as a `tool_result` block with `is_error` set to `true` and the explanation in `content`:

```json
{
  "type": "tool_result",
  "tool_use_id": "toolu_01C4D5E6F7G8H9I0J1K2L3M4",
  "content": "Error: The path /memories/notes.txt does not exist",
  "is_error": true
}
```

Developers who have implemented the text editor tool will recognize the approach, since the two tools handle errors in similar ways.

**One `view` call returns an enormous amount of text.**
The `view` command reads memory. You can limit how many characters it returns and leave Claude to fetch the rest in pages using `view_range`. Address the cause as well: monitor file sizes and enforce a maximum on how large any file may grow.

**A path containing `%2e%2e%2f` got past the filter.**
That string is a URL-encoded traversal sequence. A filter that looks only for literal `../` and `..\\` misses it. Reject the literal patterns, watch for the encoded ones, and add a structural check: require the `/memories` prefix, resolve the path to canonical form, and confirm that it remains within the memory directory. Use your language's own path security utilities for that step; in Python they include `pathlib.Path.resolve()` and `relative_to()`.

**Storage is full of files from long-finished work.**
Expiration is the application's responsibility. Add a periodic cleanup that removes memory files no one has accessed in a long time.